**Skills, MCP servers, agent definition: still usable when self-hosting**

Skills, MCP servers, and the agent definition all carry over when a Claude Managed Agents (beta) agent leaves a cloud environment, run by Anthropic, for a self-hosted sandbox, run by you. Memory stores belong on that list conditionally. They carry over in general, but not on Claude Platform on AWS or Claude Models on Google Cloud (Anthropic managed), where only cloud environment sessions can use them. Repository skill discovery is a separate cloud environment feature, and it stops working after the move.